**Worked example: from a Q3 report to a table with prompt chaining**

Prompt chaining splits a task into sequential subtasks, each of which builds on the previous results. The Claude Cookbook notebook "Basic workflows" (December 2024) demonstrates it in Python on structured data extraction and formatting. Its sample function, which is not production code, uses the `llm_call` helper from the `util` module for every model call:

```python
from util import extract_xml, llm_call

def chain(input: str, prompts: list[str]) -> str:
    """Chain multiple LLM calls sequentially, passing results between steps."""
    result = input
    for i, prompt in enumerate(prompts, 1):
        print(f"\nStep {i}:")
        result = llm_call(f"{prompt}\nInput: {result}")
        print(result)
    return result
```

The variable `result` starts as the original input and is overwritten on each pass, so a step sees only its own prompt and the output of the step before it. Every intermediate result is printed, and the last one is returned.

The example input, `report`, is a plain-text Q3 performance summary with sentences such as "Revenue grew by 45% compared to last year." The list `data_processing_steps` holds four prompts:

1. Extract the numbers and their metrics as 'value: metric' lines.
2. Convert the values to percentages where possible.
3. Sort the lines in descending order by numerical value.
4. Format the sorted data as a markdown table with Metric and Value columns.

Every one of the four prompts carries a short sample of the output format it wants, such as `92%: customer satisfaction`. One line runs the workflow:

```python
formatted_result = chain(report, data_processing_steps)
```

The table recorded in the notebook begins with Customer Satisfaction at 92% and ends with Customer Churn at 5%.